**Q: I'd like a running total of tokens removed by Claude's context editing, and I planned to write `resp.ContextManagement.AppliedEdits` straight into a loop. Is that safe in C#?**

Add a null guard first. In the Anthropic C# SDK, `BetaMessage.ContextManagement` is a nullable field, and it sits apart from the content blocks. Once it is known to be present, each entry in its `AppliedEdits` reports `ClearedInputTokens`, the number of input tokens that the edit cleared:

```csharp
if (resp.ContextManagement is { } ctx)
{
    foreach (var edit in ctx.AppliedEdits)
        Console.WriteLine($"cleared {edit.ClearedInputTokens} tokens");
}
```

The pattern `is { } ctx` matches only a non-null value and binds it to `ctx`. Context editing is a beta feature, so `resp` here comes from `client.Beta.Messages.Create`.